The header value `mid-conversation-output-config-2026-07-01` is the single beta opt-in that per-message effort needs. Per-message effort is the Claude Messages API beta, on select models, that sets a new effort level for later turns. As with other beta headers, this one grants access to an experimental capability before it joins the standard API. The Python SDK sends it through `betas`:

```python
client = anthropic.Anthropic()

response = client.beta.messages.create(
    model="claude-opus-5-6",
    max_tokens=4096,
    output_config={"effort": "high"},
    messages=[
        {"role": "user", "content": "Plan a migration from SQLite to PostgreSQL in three short steps."},
        {"role": "assistant", "content": "1. Export the SQLite data. 2. Create the PostgreSQL schema. 3. Import the data and verify row counts."},
        {"role": "system", "content": [], "output_config": {"effort": "low"}},
        {"role": "user", "content": "Summarize the plan in one sentence."},
    ],
    betas=["mid-conversation-output-config-2026-07-01"],
)
```

Amazon Bedrock (`bedrock-runtime`) takes the value in the request body's `anthropic_beta` array instead.